**Is `max_tokens` only for the visible answer?**

*I sized it to fit our replies back when thinking was off on Claude Sonnet 5.5. Reasoning has a separate allowance, right?*

On Claude Sonnet 5.6 it shares the same one: thinking counts toward `max_tokens` (`maxTokens` in Java and PHP, `MaxTokens` in C# and Go). Since this model runs adaptive thinking on every request, a limit sized for the reply alone now has to cover the reasoning too, so revisit the number.

If you run an agent, watch for a second change. The progress updates that Claude Sonnet 5.6 gives between tool calls come back empty by default. Neither change triggers an API error, so update how your code reads responses before you switch.